Searching a Claude API error message for the `wrkspc_` ID you put in `anthropic-workspace-id` can come up empty, because one error names the workspace by its UUID. It appears when your Developer API key can't reach that workspace: for example, no such workspace exists, the key works only in a different one, or the owner of an organization-scoped key can't access it. That error is the 404 `not_found_error` with the message ``Workspace `<uuid>` not found.``